A sandboxed MCP (Model Context Protocol) server asked to write a file to `~/sensitive-folder` can be stopped with this result:

```
✗ Error: EPERM: operation not permitted, open '/Users/ollie/sensitive-folder/test.txt'
```

The block comes from a `filesystem` object holding `"allowWrite": ["."]` and `"denyWrite": ["~/sensitive-folder"]`. That object, which also accepts `denyRead`, sits beside a `network` object containing `allowedDomains` and `deniedDomains`. Both belong in `~/.srt-settings.json`, the settings file of Anthropic Sandbox Runtime (`srt`), whose README shows this example.